**Choosing honest status labels for a Claude Managed Agents dashboard (beta)**

A dashboard that displays dynamic workflow runs, the large multi-piece jobs an agent launches inside a session, should claim only what the events support.

**Where the data comes from.** The API has no endpoint that lists runs. Whenever the dashboard reconnects, it lists the session's events with `types[]` set to `workflow_run.created` and `workflow_run.status_ended`. Any run with a creation event and no end event is open. Adding `workflow_run.status_running` and `workflow_run.status_idle` to `types[]` yields each open run's state from its newest status event, once it has one.

| Situation | Suggested label | Avoid |
|---|---|---|
| Open run, no status event yet | "Started" | "Running" |
| Newest event is `workflow_run.status_running` | "Reported running" | "Working now" |
| Session idle, a paused run open | "Unfinished, paused" | "Complete" |
| Run ended while the session is paused at its budget | "Waiting for budget change" | "Complete" |

**Why the caution.** `workflow_run.status_running` does not prove that any thread is at work, and a run paused after an interrupt might still display as running.

The session-level badge can mislead as well. A running run keeps the session in `running`, with one exception: a `requires_action` idle when no thread is working and one waits on the client. A paused run does not hold the session there, so the session can go idle with work outstanding.

For the budget row, the agent gets its turn on the finished run's ending notice (the server's off-stream message that a run is over) only after the budget is raised or removed. Sessions with an outcome defined need one more caveat: evaluation never begins while a run is running, though the agent's turn on that notice can begin one.